The `error_code` value `cmek_key_disabled` and its companion `cmek_key_network_blocked` come from the Plugins API, which manages plugins in Claude Enterprise organizations. Each one reports that the organization's customer-managed encryption key is unavailable, and each arrives with HTTP status `400`. Archive downloads, plugin creates, version creates, and served-version changes can return either code during a key outage. A delete of a plugin in the library marketplace can return `cmek_key_disabled`. Because the Plugins API also uses `400` for other errors, such as `scan_failed` and `unsupported_charset`, the code is what points to the key.